While adding or marking an end customer's user profile, a platform operator might see a Verification Portal link (https://portal.anthropic.com) in the Claude Console. That link isn't needed for a customer whom the platform marked as eligible for Enterprise Frontier Safeguards (EFS). Nor, on Claude Platform, does that customer get an EFS verification link created or sent by the platform. What replaces Anthropic's verification in this case is the platform's eligibility mark.